**What are the actual steps to make Cloud Identity hand off to our IdP for Claude Desktop on 3P's Google sign-in?**

Two steps are needed for the in-app Google sign-in to Google Cloud's Agent Platform (formerly Vertex AI). First, in the Google Admin console, set up SSO with a third-party IdP and assign the SSO profile to the organizational unit that holds your Claude Desktop users. Second, provision those users into Cloud Identity, either through SCIM from your IdP or with Google Cloud Directory Sync. Provisioning is what lets your IAM grants resolve to those users, so don't skip it. As an optional third step, set `inferenceVertexOAuthLoginHint` so that Google bypasses its account chooser and sends users straight to your IdP.